**We're not an agency, just one company with several brands and locations. I assume the portfolio tool in Windsor.ai for Paid Media is only for agencies?**

It fits your case too. In Windsor.ai for Paid Media, a plugin in the Claude marketplace, `portfolio-analyst` runs the same Windsor.ai review across many accounts at once. Those accounts can be every client of an agency, or they can be every brand, site, location or market of one business. The result comes back as one row per client or brand, with flags. For multi-step performance work on a single business or client, the plugin has `paid-media-analyst`.